A team that wants its Claude traffic to fit existing AWS IAM roles, policies and auditing has a different need from a developer running a quick script on a laptop. Claude Platform on AWS serves both without changing the request format or the base URL. The developer can use API key authentication, which suits local development and scripts. The team's fit is the platform's primary, enterprise-native method: AWS IAM with Signature Version 4 request signing, known as SigV4.